**Semrush plugin for Claude: how many tools, and what are they called?**

Fourteen. The Semrush listing in the Claude marketplace names these tools:

- `execute_report`
- `get_report_schema`
- `audience_research`
- `backlinks_research`
- `competitors_research`
- `domain_overview`
- `keyword_research`
- `organic_research`
- `paid_search_research`
- `position_tracking`
- `projects`
- `shopping_research`
- `site_audit`
- `traffic_overview`

Seven of the 14 names end in `_research`: those for audience, backlinks, competitors, keyword, organic, paid search and shopping. Two names refer to reports (`execute_report` and `get_report_schema`), and two are overviews (`domain_overview` and `traffic_overview`). The remaining three Semrush tools are `position_tracking`, `projects` and `site_audit`.